**Q: When I route a turn from Claude Fable 5.2 to a different model and later come back, should I strip the thinking blocks myself so I don't get errors or pay for them?**

Leave them in and keep sending the whole conversation. The Claude API drops any thinking blocks that the current model can't read. Those dropped blocks aren't billed, and the request succeeds.

To see what was removed, add the `thinking-binding-controls-2026-08-01` beta header. The response then lists every dropped block in `input_transformations`. The name differs in some SDKs:

- Java and PHP: `inputTransformations`
- C# and Go: `InputTransformations`